**Q: I have an Anthropic API key and a terminal. What's the quickest curl command to pull one model's info?**

Put your key in the `ANTHROPIC_API_KEY` environment variable, set `MODEL_ID` to a model identifier or alias, and call the Claude API's beta Get a Model endpoint:

```bash
curl https://api.anthropic.com/v1/models/$MODEL_ID \
    -H 'anthropic-version: 2026-10-21' \
    -H "Authorization: Bearer $ANTHROPIC_API_KEY"
```

The request goes to `api.anthropic.com`, sends the version header `anthropic-version: 2026-10-21`, and passes the key as a bearer token in the `Authorization` header. Keep the double quotes around that last header so the shell expands the variable. A successful 200 response is a `BetaModelInfo` object describing the model.